Opus Growth, an advertising plugin in the Claude marketplace, builds campaigns from a user's brief. Its listing says the brief can become a campaign on Google Ads, Meta Ads, Microsoft Advertising, TikTok Ads or LinkedIn Ads. The listing also sets a condition on every change: the plugin shows it as a preview and applies it only after the user confirms.